**The Claude directory submission portal**

The directory submission portal is a developer portal that Anthropic announced on September 25, 2026, in a post titled "Build plugins for Claude." Developers use it to submit plugins to the Claude directory, follow those plugins through review, and see usage analytics once they are live. A plugin is a package of MCP connectors, Agent Skills, or both.